**Q: I've built reporting agents before, and they crawl when several integrations are involved or die when one fails. How does the growth-pulse skill in Anthropic's Small Business plugin deal with that?**

For speed, it instructs Claude to dispatch every connector call in parallel, in a single batch. The file `reference/data_sources.md` maps each metric to the tool that supplies it. The stated reason is that serial pulls turn the report into "a wait nobody sits through twice."

For failures, the rule is simple: when a source errors or is missing, Claude should record that and move on. growth-pulse is designed to say something useful with one connector and something excellent with six, so the report does not depend on every integration responding.